**Getting updated project instructions into a running session**

After you change the instructions in your project-root or user-level CLAUDE.md, a running Claude Code session continues with the version it loaded when the session started. It holds that version in memory, which is also why the edit leaves the prompt cache untouched. Three actions trigger a reload of these files: the `/clear` command, the `/compact` command, and restarting Claude Code.